The tracked branch is how a plugin listed in Anthropic's directory stays current. After the first submission, the developer merges to that branch as in any normal release, with no need to resubmit. The directory picks up each commit and scans it. Once the new version is published, the directory serves it to the people who have the plugin.